**I've built a few email-drafting setups and they always sound generic. What goes into the inbox skill Anthropic's reps use, and how do the drafts end up sounding like each person?**

According to John Albert's August 2026 account, the inbox skill used by Anthropic's business development team has three components. The first is a thin system prompt. The second is the team's sales knowledge base, a document of common inbox questions and best answers, which serves as context and as the source for product facts. The third is a profile of the individual rep's writing style. That last piece addresses the generic tone: each rep builds a personal voice profile with a separate voice skill, which reads through documents, messages, and emails that the rep has written.